**Can I get Claude usage and cost for all our Claude for Government organizations from one script, and would that expose who typed what?**

Yes to the first part, and no to the second. A tenant usage key, a beta feature created in the Claude for Government tenant admin portal, lets a script call the Analytics API and read usage and estimated cost across the organizations in your tenant. You can get one combined total or a breakdown by organization.

Nothing about individual people comes back. Members' names, email addresses, and IDs are not returned. Conversation content, files, and anything your users type into Claude are not returned either. What you receive are usage figures and cost estimates, and the cost is an estimate.